**Version 0.5.8 of the Anthropic TypeScript SDK**

Version 0.5.8 of the Anthropic TypeScript SDK (anthropic-sdk-typescript), released on 2023-07-22, had one feature, a streaming change: a request threw an error immediately if the signal passed in was already aborted. The signal in question is the `signal` request option, which the client had begun accepting in version 0.5.5 on 2023-07-13, nine days earlier.